Sharing folders and calendars in Google comes before any test of Claude's access to them from a Claude Tag channel. A folder or calendar that the connected Google account cannot see is outside Claude's reach as well, so the admin grants that account access in Google first. The rule applies to a Google Drive, Google Calendar, or Gmail connector that was added through Google sign-in, whose reach equals what the signed-in account can see.